**Whose bill, and whose capacity?**

A writing tool built on the Messages API might prefer that each business customer pay for its Claude usage directly, through that customer's own Claude organization. Linked billing makes this possible. A separate question is whether a request can use the Priority Tier capacity that your organization holds, and the platform feature that allows it is service tiers.